Ingrid builds presentations and shared write-ups with Claude on her personal Free account. At the insurance company where she works, which has a Claude Enterprise plan, she can't find the same starting points, and it is still September 2026.

What she uses at home are the Docs, Slides, and Design templates. Templates are starting points for artifacts, the documents, decks, and designs that Claude opens beside a conversation. These three templates are available on all Claude plans (Free, Pro, Max, Ultra, Team, and Enterprise) and are on by default.

Enterprise has one exception in timing. There, Docs, Slides, and Design turn on by default on October 15, 2026. Owners can turn them on before that date, so Ingrid can ask an owner of her company's Enterprise plan to enable them early, or she can wait for October 15.